**Checking which managed sources merged on a Claude Code machine**

After turning on `managedSourcesBehavior: "merge"` so that Claude Code v2.1.242 or later combines all of an organization's admin-delivered settings, an administrator needs to see which sources took part on a given machine. The check runs in a terminal on that machine, because the Claude Desktop Code tab leaves the information out. Start the Claude Code CLI, run `/status`, and read the `Setting sources` line. A value such as `(remote + file, merged)` after `Enterprise managed settings` names the combined sources, here server-managed settings and `managed-settings.json`. An unlisted lower source may still be contributing `env` variables.